**Adding interface elements to the Claude Customer Support Agent**

A contributor who adds to the interface of the Customer Support Agent quickstart writes React function components with hooks, defines proper interfaces under strict-mode TypeScript, and keeps formatting in line with the ESLint Next.js configuration. These expectations come from the CLAUDE.md of anthropics/claude-quickstarts, which also names the library to use for the UI components themselves: shadcn/ui.